Ingrid wrote one Go helper to process the result of every listing call in her reporting tool. It compiles for models and then fails with a type error when she passes it agents.

List methods in Anthropic's Go SDK do not all share a pagination type. `client.Beta.Models.List` and `client.Beta.Messages.Batches.List` return `*pagination.Page[...]`. `client.Beta.Agents.List` returns `*pagination.PageCursor[...]`, and so do the list methods for telemetry destinations, their workspaces and Academy enrollments: `client.Organization.TelemetryDestinations.List`, `client.Organization.TelemetryDestinations.Workspaces.List` and `client.Organization.Academy.Enrollments.List`.

```go
// *pagination.Page[anthropic.BetaModelInfo]
models, err := client.Beta.Models.List(ctx, modelParams)

// *pagination.PageCursor[anthropic.BetaManagedAgentsAgent]
agents, err := client.Beta.Agents.List(ctx, agentParams)
```

Being under `client.Beta` does not settle the type, since the beta methods use both. Ingrid splits her helper in two, one for `Page` and one for `PageCursor`.